**Triage exercise: routing five questions raised during a Claude migration**

During a planning meeting about replacing an older Claude model in a chat feature built on the Claude API, a team lead collected five open questions. Each one is routed below to the Claude Platform resource that fits it.

| Question from the team | Where it goes |
|---|---|
| "Where do we find guides for getting from our current Claude version to a newer one?" | The "Migration guides" page |
| "How does Claude Haiku 5.5 perform next to Claude Sonnet 5.6?" | Models overview |
| "What is the detailed specification of the Claude API?" | API overview |
| "Has the API been updated lately?" | Claude Platform release notes |
| "We hit an issue partway through the migration. What now?" | Support |

The first row concerns the migration itself. The "Migration guides" page in the Claude Platform documentation brings together the guides for moving to the latest Claude models from previous versions.

Rows two to five are the four sources of help that accompany a migration. The two overviews have similar names but different jobs: a comparison of how models perform belongs to the Models overview, whereas detailed specifications belong to the API overview. The release notes deal with API updates. Support differs from the other three in being contacted rather than read, and it is there for any issues that a developer encounters while migrating.